Someone who wants a downloaded copy of a team's Claude usage analysis without losing the ability to click into details can get one in HTML format from a smart report, a Claude Enterprise feature. The drilldowns stay intact in that file. For narrowing down what is shown, a smart report also supports filtering by subcategory.